**`strictKnownMarketplaces` in Claude Code**

`strictKnownMarketplaces` is the managed setting that acts as the marketplace allowlist in Claude Code. It is the option to use for restricting what users can install. Because it belongs to managed settings, it sits outside any marketplace's catalog. The `marketplace.json` file that a marketplace owner publishes contains no field that limits which other plugins or marketplaces its users may install from.